**Q: I've always written findings witness by witness. The claude-for-legal investigation skill lays them out the same way, doesn't it?**

No. The internal-investigation skill in Anthropic's employment-legal plugin organizes a memo's Factual Findings by issue, giving each allegation its own section. Its template says the layout is "Not by witness, not purely chronological." Within each issue, the skill tells Claude to narrate what the evidence shows and to cite the IDs of investigation log entries inline in brackets. Documentary evidence is quoted where it is significant. When accounts conflict, Claude is instructed to present the conflict directly and not to smooth it over.